**When a growth hook needs scrutiny: the case of Gamma**

A product can be liked without being adopted. Gamma, an AI-powered presentation platform, was in that position before generative AI arrived. Co-founder Jon Noronha put it this way in Anthropic's customer story: "People liked our product, there was clearly promise, but it was missing that really strong hook that gave people a reason to abandon something they were really familiar with to use it." In 2022, widely available image generators and large language models (LLMs) changed the team's direction, and generative AI became the missing hook.

The launch in March 2023 came with a video that quickly went viral. "Ever since then, it's been a runaway train," Noronha said. Users loved the app for building presentations from scratch and for iterating on the content and design of slides.

Success raised a new question. Once the AI generation flow proved to be a primary driver of business growth, the team examined its data to see how well its initial LLM choices were performing. Those models handled simple tasks, such as one-line prompts in English, but struggled with advanced ones, such as turning a long document into a presentation. Feedback on advanced use cases ran about 50% positive and 50% negative. "That's an F," Noronha said.

Cost had also become a concern as the viral growth kept scaling. Claude first drew the team's attention for its state-of-the-art performance and cost-effective price point, so Gamma decided to A/B test Claude 3 Haiku against its existing solution, running the two side by side to compare results.